An in-house privacy counsel at a software company has spent months approving new projects and suspects that the published privacy policy has fallen behind. She also gets asked about ideas that haven't launched yet.

The policy-monitor skill handles both needs. It belongs to the privacy-legal plugin (the Privacy Counsel Plugin) in Anthropic's GitHub repository anthropics/claude-for-legal, and its purpose is to keep a privacy policy current with actual practice. It has two modes. The first is a weekly sweep of saved privacy impact assessments (PIAs), data processing agreement (DPA) reviews and triage results, looking for drift between policy and practice. The second is a direct query about a proposed new practice. She would use the sweep for past approvals and the direct query for upcoming ideas. In both modes the output names the gap and suggests language, as a draft for attorney review.